# Design note: adding the Anthropic-managed provider when you already use Agent Platform

**Context.** An organization runs Claude Desktop on 3P (Claude Desktop with third-party inference) against Google Cloud's Agent Platform, formerly Vertex AI. It is weighing Claude Models on Google Cloud (Anthropic managed).

**Treat it as a separate deployment.** Google manages Agent Platform, while Anthropic operates the other service. The two are deployed by different paths, and buying the Claude API straight from Anthropic is a third path.

**Region selection is unavailable.** In the Anthropic-managed service, `global` is the default inference geography of every workspace, and that setting is read-only. Agent Platform is the option for selecting a region for inference.

**The existing OAuth client stays with Agent Platform.** For in-app Google sign-in, which needs Claude Desktop 19.28495.1 or later, create a fresh client in the Google Cloud console through **APIs & Services > Credentials > Create credentials > OAuth client ID**, with **Desktop app** as the application type. A new client prevents Claude Desktop from reusing an earlier sign-in that has broader access. The app configuration takes both the new client ID and its client secret.

**Model lists depend on the authentication method.** On the Anthropic-managed provider, the administrator lists the models under in-app Google sign-in, gcloud sign-in and a credentials file. Under a helper script, meaning the organization's own tooling gets the Google access tokens, Claude Desktop finds the models.